Priyanka maintains a Python client library that speaks the Model Context Protocol (MCP), and she has mapped out a five-year plan: contributor, then steady promotions, until she reaches the seat that decides where the protocol goes. She wants to know what to put in the last box.

SEP-2148, the MCP Contributor Ladder (a Specification Enhancement Proposal of the Process type, created 2026-01-15, status Final), calls that seat Lead Maintainer. It holds ultimate authority over MCP's direction and governance. Her plan cannot end there, because the role is a lifetime appointment reserved for the project's founders and has no defined advancement path. Someone assumes it only through succession, when that becomes necessary. The ladder she can climb runs from first-time contributor through Core Maintainer. As a Final SEP it is a historical record of the accepted design, and later changes are not reflected in it.